The file `eval/replay.md` in Anthropic's oncall-kit GitHub repository, a reference implementation for putting Claude in a team's incident channel, defines three standing operational metrics. They are on-call health, a rubber-stamp fraction, and a "bad change escaped" counter. All three are tracked weekly. The document describes them as the numbers that outrank the replay score, which is the grade from re-running Claude's triage on past resolved incidents. They rank higher because they judge the on-call system as a whole, not one diagnosis at a time.